# How to connect a TypeScript service to an MCP server with a client secret

These steps connect a background service to a Model Context Protocol (MCP) server through the OAuth Client Credentials extension, which authenticates an application when no user is present. They use the official MCP TypeScript SDK.

**1. Install the package.** Run `npm install @modelcontextprotocol/client`. The equivalent for a Python service is `pip install mcp`.

**2. Create the provider.** `ClientCredentialsProvider` takes the client ID, the client secret and `expectedIssuer`.

**3. Give the provider to the transport.** `StreamableHTTPClientTransport` accepts it as the `authProvider` option.

**4. Connect, work and close.** Pass the transport to `client.connect`, make calls, then close the transport.

```typescript
import {
  Client,
  ClientCredentialsProvider,
  StreamableHTTPClientTransport,
} from "@modelcontextprotocol/client";

const provider = new ClientCredentialsProvider({
  clientId: "my-service",
  clientSecret: "s3cr3t",
  expectedIssuer: "https://auth.example.com",
});

const client = new Client(
  { name: "my-service", version: "1.0.0" },
  { capabilities: {} },
);

const transport = new StreamableHTTPClientTransport(
  new URL("https://mcp.example.com/mcp"),
  { authProvider: provider },
);

await client.connect(transport);
const tools = await client.listTools();
console.log(tools.tools.map((t) => t.name));
await transport.close();
```

Set `expectedIssuer` to the issuer of the authorization server that provisioned the credentials. With the issuer pinned this way, the client refuses to send the credentials to any other authorization server that the MCP server might advertise. The Python providers call the same setting `issuer`.

The value `"s3cr3t"` is only a placeholder. A client secret is a long-lived credential, and a leaked one lets an attacker silently authenticate as the application until it is rotated. Keep it in a secrets manager, never in source code or in environment files checked into version control, and rotate it on a regular schedule and immediately after any suspected compromise.